To see what each member has spent so far this month, check where spend limits stand, and then give blocked people more room, a Claude Enterprise admin needs just one page: Organization settings > Usage. From there, the default limit for a seat type can be raised, or higher limits can be given to the members who hit it. Remaining credits appear there as well, but only for self-serve plans.